Batching through the Message Batches API cuts the price of Claude API work by 50 percent. It is meant for requests whose results aren't needed right away. For a Claude Console organization that spends the monthly API credits included with a Claude Max, Ultra, or Team plan, the lower price means each batched job consumes fewer of those credits. Work that needs an immediate response isn't a fit for it.